A game studio licenses a dialogue-writing tool to other studios and lets each one pick a model from a dropdown. Now that licensees will pay for their own Claude usage, the developer has to check that dropdown against what is allowed.

Linked billing, a beta feature of Claude Platform OAuth on the Claude API, lets customers pay through their own Claude organization. It supports these models:

- Fable: `claude-fable-5-2`, `claude-fable-5-1`, `claude-fable-5`
- Mythos: `claude-mythos-5-2`, `claude-mythos-5-1`, `claude-mythos-5`, `claude-mythos-preview`
- Opus: `claude-opus-5-6`, `claude-opus-5-5`, `claude-opus-5`, `claude-opus-4-8`, `claude-opus-4-7`, `claude-opus-4-6`, `claude-opus-4-5-20251101`
- Sonnet: `claude-sonnet-5-6`, `claude-sonnet-5-5`, `claude-sonnet-5`, `claude-sonnet-4-6`
- Haiku: `claude-haiku-5-5`, `claude-haiku-4-5-20251001`

The developer compares each dropdown entry with these twenty IDs. Requests that send the `billing_policy` field, which decides who pays, also need the beta header `user-profiles-billing-2026-10-01`.